**The profile was edited, but nothing changed**

Oluwaseun manages devices for a publisher. He lengthened the session cleanup periods for the editors in his device management tool, yet some laptops kept deleting on the old schedule.

In Claude Desktop on third-party (3P), the place of the change matters. Devices that use a bootstrap server for their configuration ignore these keys in the MDM profile, so the change belongs in the server's response. With either source, he sets `chatSessionRetentionDays`, `taskSessionRetentionDays`, and `codeSessionRetentionDays` to `3650`, the longest period. He can also leave them out, which keeps sessions until the user deletes them.

Macs need one more check. If they get these keys from an MDM profile and have a machine profile for the app, he makes the change in the machine profile, then removes the three keys from any user profile.